Kenji is building an internal dashboard for a travel agency's support desk. The first screen should show every supervision group on the company's phone account, and clicking one should open its details. He requested a single read permission and wonders whether it covers both screens.

According to the Zoom plugin's granular OAuth scopes reference in anthropics/knowledge-work-plugins, Zoom Phone lists two different read scopes for monitoring groups. "Get monitoring group by ID" uses `phone:read:monitoring_group:admin` or `phone:read:monitoring_group:master`. "Get a list of monitoring groups on an account" uses `phone:read:list_monitoring_groups:admin` or `phone:read:list_monitoring_groups:master`.

The difference lies in the resource name: singular `monitoring_group` for one group fetched by ID, and `list_monitoring_groups` for the account-wide list. Kenji's overview screen calls the list endpoint and his detail screen calls the by-ID endpoint, so he requests both scopes.